A Client ID Metadata Document (CIMD) is one way for Claude to identify itself as an OAuth client to a remote MCP server's authorization server. Claude normally selects it only when the authorization server metadata advertises both of these values:

```json
{
  "client_id_metadata_document_supported": true,
  "token_endpoint_auth_methods_supported": ["none"]
}
```

With either one missing, Claude normally falls back to Dynamic Client Registration (DCR). The `"none"` entry is required because Claude's CIMD client authenticates as a public client at the token endpoint in that case.